Ferry schedulers at an island transport company want their agent to use two in-house resources. One is a tide-window calculator written by a staff developer, and the other is an MCP (Model Context Protocol) server for vessel maintenance that only the office network can reach. The developer would rather not operate a tunnel.

A self-hosted sandbox worker in Claude Managed Agents (beta) covers both with custom tools, which are tools your own code runs. For the calculator, declare a `custom` tool on the agent and register the implementation with the worker. For the maintenance server, make the worker the MCP client and declare the server's tools as custom tools. That server then needs no tunnel and no inbound connectivity from outside the network. Anthropic receives the declared tool definitions, each call's input, and the result the worker posts back.